**Change effort level?** is a confirmation that Claude Code can show after you press one of its effort keyboard shortcuts: `Shift+Up`, `Shift+Down`, `Ctrl+X =` or `Ctrl+X -`. These keys move the effort level, which balances token spend against capability, one step up or down. If the question appears and you confirm, Claude's next response can take longer and cost more, because the change causes a prompt cache miss.